**Field guide to the five variables behind a Managed Agents tool loop**

Anthropic's Python reference loop for custom tools in Claude Managed Agents (beta; Python 3.11 or later, `anthropic` 2.19.0 or later) keeps its state in five names:

```python
seen, calls, states, tasks = set(), {}, {}, {}
done = False
```

**`seen`** holds event IDs, so an event that arrives in both the history and the live stream is handled once. An ID is added only when the event has `processed_at`. A queued event stays out of the set and is handled a second time when its processed copy shows up.

**`calls`** maps the ID of each tool-use event to the event.

**`states`** records what happened to a call. Confirmations are written with `states.setdefault(event.tool_use_id, event.result)`, so the earliest processed `user.tool_confirmation` stands and later ones change nothing. Results use plain assignment and always replace the entry with `"closed"`, after which the call gets no prompt and no run. The key comes from a different field for each kind of call:

| Tool-use event | Closing event | Key field |
|---|---|---|
| `agent.custom_tool_use` | `user.custom_tool_result` | `custom_tool_use_id` |
| `agent.tool_use` | `agent.tool_result` | `tool_use_id` |
| `agent.mcp_tool_use` | `agent.mcp_tool_result` | `mcp_tool_use_id` |

**`done`** becomes true on a `session.status_idle` whose `stop_reason.type` is anything other than `requires_action`, and `calls` is emptied at that moment. With `requires_action` the turn is still open and calls keep being answered. A following `session.status_running`, `user.message` or `user.define_outcome` sets `done` back to false.

**`tasks`** maps a step and call ID to a running asyncio task. It is the one variable that survives a reconnect. The other four are reset and rebuilt from the complete history before any task is started or cancelled, so an open prompt or a running tool that is still needed continues without a duplicate.